**Building the federation credentials object by hand in every EKS service feels repetitive. Is there a shorter way to set up the Anthropic client?**

Yes. The Anthropic SDK reads the Workload Identity Federation environment variables automatically, so a client needs no arguments once the Pod spec sets these five:

- `ANTHROPIC_IDENTITY_TOKEN_FILE`, the path of the projected service-account token
- `ANTHROPIC_FEDERATION_RULE_ID`
- `ANTHROPIC_ORGANIZATION_ID`
- `ANTHROPIC_SERVICE_ACCOUNT_ID`
- `ANTHROPIC_WORKSPACE_ID`

In Python, construction shrinks to this:

```python
import anthropic

client = anthropic.Anthropic()
```

The SDK takes its identity token from the file named by `ANTHROPIC_IDENTITY_TOKEN_FILE` and exchanges and refreshes it for Claude API access.